**Mapping crypto transactions to accounting entries on Tres Finance**

A crypto organization on the Tres Finance platform needs ERP rules so that each type of transaction lands in the right entries of its chart of accounts, the list of accounts it books against. Walking a user through building those rules with a layered rule engine is the job of a Claude Code skill called `tres-erp-rule-suggestions`. That skill ships inside the official TRES Finance plugin, which sits in the GitHub repository `anthropics/claude-plugins-community`.